A coaching director at a wellness company doubts that an AI assistant can sound like her staff, and she asks whether anyone has had their own coaches grade one more than once. Wondr Health did this with Wonda, its Claude-powered AI coach. Wonda went through two rounds of scored human evaluation, and the Wondr Health case study reports that its scored response quality kept improving between them. The coaching and clinical teams gave it a strong reception on three qualities: tone, empathy, and personalization. Those two groups were the ones who most needed to trust Wonda. The case study gives no numeric scores for either round, and the evaluation came before the beta with real participants, so the director should read it as internal reviewers' judgment.